**Why a cloud session starts in auto mode in Claude Code**

A terminal or VS Code session that opens in auto mode, although no mode was ever set, may have been moved to Sonnet 5 or Sonnet 5.5 on one of three providers: Microsoft Foundry, Google Cloud's Agent Platform or Bedrock Mantle. Claude Code made this the starting behavior for such sessions in release 2.1.332. To prevent it, give the setting `disableAutoMode` the value `"disable"`.